supersurf-forecast is one of the two components of the Supersurf plugin for Claude. It directs Claude to answer where and when to surf, what a spot's forecast and tides are, and which surf schools are near that spot, drawing these answers from Supersurf's forecasts. Its description says to use it when a person asks where or when to surf, or asks how the waves or wind look at a spot.